**Q: My CI step calls a custom command through `claude -p`. It used to return 0 even when the command's shell step broke. Now the job fails. Is that a bug?**

No, it was a deliberate change. Claude Code 2.1.346 (December 11, 2026) changed `claude -p` with text or JSON output to exit with status 1, not 0, when a skill or custom command can't build its prompt. A failing shell command inside the skill or custom command is one such case. Before that release, the run exited with status 0 despite the failure, which is why your job looked healthy. Fix the shell command that fails so that the prompt can be built, and update any script that expects status 0 in this situation.